Developers who want a shopping agent or a merchant agent built on Claude can begin with an open-source blueprint. It works whether they choose the Messages API, the Claude Agent SDK, or Claude Managed Agents, since it runs on each of the three. The Claude Platform production guide that covers building from this blueprint is the commerce agent guide.